When a Claude application has to reach GitHub, AWS, or a database, the developer can connect to a wrapper that sits in front of that outside service and already contains working tools. Those tools come pre-built, so they are ready for use right away rather than needing to be written first. In the Model Context Protocol (MCP), a wrapper of this kind is called an MCP Server.